What might the Tamberwick Home support agent look like as one agent loop instead of a router in front of six subagents? The support-desk example in Anthropic's single-agent-loop-kit includes a version that answers this. It is described as "one end state", the same agent as a single loop. Readers can find it in the `single_loop/` directory under `examples/support-desk`.